Kofi is building his first Claude Code plugin, with hooks, an MCP server, a language server, and a monitor. He assumes he must list every configuration file by path somewhere before anything loads.

Claude Code's standard plugin layout spares him that work. Every component type has a default location under the plugin root, used whenever the manifest doesn't point elsewhere:

- Manifest (metadata and configuration, optional): `.claude-plugin/plugin.json`
- Hook configuration: `hooks/hooks.json`
- MCP server definitions: `.mcp.json`
- LSP server configurations: `.lsp.json`
- The monitors array: `monitors/monitors.json`

Only the manifest goes inside `.claude-plugin/`, and everything else sits at the plugin root. If Kofi skips the manifest, Claude Code loads the components it finds in these places. He needs one when he wants metadata, `userConfig`, an inline component definition, or a component outside its default location.